If a Claude Code request to Amazon Bedrock fails with an error naming a content-type, the streaming response arrived with a type other than `application/vnd.amazon.eventstream`. That error means a gateway or proxy along the way is transforming the response. Fix it at the gateway by having it pass both the `Content-Type` header and the body through unchanged. An environment variable that bypasses the check does exist, `CLAUDE_CODE_DISABLE_BEDROCK_CONTENT_TYPE_GUARD` with the value `1`, in Claude Code v2.1.208 or later, but correcting the gateway is preferred over setting it.